Running several Claude Code sessions at once, each on a different branch of the same repository, calls for a separate directory per branch, since a session is bound to the directory it runs in. The git feature that produces one directory for each individual branch is git worktrees, which makes it the tool for parallel Claude sessions.